**Connecting to an MCP server while its issuer mismatch is being fixed**

Sometimes you need to reach an MCP server from Claude Code before its operator has corrected an OAuth issuer mismatch. A workaround exists, with costs that reach beyond that one server: all of your servers lose a defense against authorization server mix-up attacks, and token requests may travel over plain HTTP. Prefer having the authorization server return the issuer it advertises. If you accept the costs, the issuer check is disabled by starting Claude Code with this setting and repeating the sign-in:

```text
MCP_SDK_GENERATION=v1
```